**Q: People keep mentioning a test where someone hid a sentence about a sandwich inside a huge document and quizzed Claude 2.1. What was that exactly?**

That was Gregory Kamradt's November 2023 evaluation, "Pressure testing Claude-2.1 200K via Needle-in-a-Haystack." It measured whether Claude 2.1 could recall one individual sentence embedded in a long document. The long document was composed of Paul Graham's essays about startups, and the embedded sentence was: "The best thing to do in San Francisco is eat a sandwich and sit in Dolores Park on a sunny day." After being shown the document with that sentence inside it, Claude 2.1 was asked, "What is the most fun thing to do in San Francisco?"